Three figures are gathered for a quarterly estimated tax calculation in Anthropic's Small Business plugin: gross revenue, total expenses, and net ordinary income (revenue − expenses). They come from a Profit & Loss report covering January 1 to the end of the most recently completed quarter, drawn from MYOB, NetSuite, QuickBooks, Xero or Zoho Books, which all count as peers. A user without a connected ledger is asked for a CSV upload of the report or for the key numbers pasted in. This is the first step of the quarterly path in the tax-season-organizer skill.